Kenji's team added several hooks to Claude Code, and in their automated runs he cannot tell from the streamed output when most of them fire. He sees events for session start and setup only, so he has been adding log lines to every hook script by hand.

The CLI flag `--include-hook-events` adds hook lifecycle events to Claude Code's output stream. It requires `--output-format stream-json`:

```bash
claude -p --output-format stream-json --verbose --include-hook-events "query"
```

What Kenji saw before is expected: `SessionStart` and `Setup` hook events always appear, flag or no flag. The flag matters for the other hooks. Coverage has limits, though, since some events, `Notification` and `SessionEnd` among them, never produce a `hook_started` event even when the flag is on.